# Four shortcuts to refuse while rolling out ZDR on Claude

Each shortcut below saves a little time when you offer zero data retention (ZDR) to eligible customers of yours ("end customers"), and each one is a mistake.

**"The test request fails, so turn on 30-day retention."** A request through the eligible customers' workspace to a model that your terms cover keeps returning `404`, or the `400` for model-specific data retention requirements, for as long as ZDR access is off. Leave the retention setting alone. If the error doesn't go away, or if the workspace already shows standard retention, raise it with your Anthropic account team.

**"The new workspace will behave like the old ones."** It starts without their settings. Inspect its spend and rate limits before use, along with its data residency settings if you run US-only inference. Companies that signed ZDR terms outside the Verification Portal should also ask the account team before routing traffic there.

**"Link the Google Cloud project now and sort it out later."** On Claude Models on Google Cloud (Google managed), ZDR can spread to all projects linked to your company, even those that you or Anthropic link after you accept the Platform Zero Data Retention terms. It might reach models beyond those terms, and the project's own data retention setting in Google Cloud might not block it. You have no way to undo it, and the account team might have none either.

**"The HIPAA-ready organization has been requested, so start sending PHI."** Using protected health information (PHI) with a model that requires 30-day retention begins with asking the account team about a separate HIPAA-ready organization. A request is not enough: send no PHI before the team confirms that it's ready.